# Decision guide: which identifier on a Claude Code event?

Claude Code's OpenTelemetry events carry several identifiers, and each answers a different question.

**To collect all work done for a prompt, use `prompt.id`.** This UUID v4 is shared by the events produced while a user prompt is processed. One filter returns its `user_prompt`, `api_request` and `tool_result` events.

**To find a message in the saved transcript, use `message.uuid`.** It is the message's UUID in the `~/.claude/projects/*/*.jsonl` files. It appears on `assistant_response`, on `user_prompt` apart from command dispatches, and, from v2.1.274, on `api_response_body`. For `api_response_body`, and for an `assistant_response` with no `tool_use_id`, it identifies the response's last transcript entry, the one the next turn's `parentUuid` chains from.

**To get the server's ID for an API request, use `request_id`.** Claude Code reads it from the `request-id` response header. Where that header is missing, as on Amazon Bedrock, v2.1.282 and later use `x-amzn-requestid`. With either header in the response, the attribute is on `api_request`, `api_error`, `api_refusal`, `assistant_response`, `api_response_body`, `tool_result` and `tool_decision`.

**To identify a request that got no server ID, use `client_request_id`.** The client generates this UUID and sends it in the `x-client-request-id` header. It pairs a request with its response and survives failures such as timeouts. Only `api_request` and `api_error` events on first-party API connections have it. Third-party provider backends, some background requests and retries through the non-streaming fallback do not.

**To match an event to a trace, try `client_request_id` again.** The `llm_request` span holds the value from the final attempt, except when the request was cancelled.